Debugging a Claude API call in a browser on your own computer takes two preparations when you work in TypeScript. First comes the credential: create a Developer API key limited to a single workspace that contains no production data, and choose a short key expiration during creation. Second comes the opt-in, because the Anthropic TypeScript SDK keeps browser support off until it is requested. The client option that requests it is `dangerouslyAllowBrowser`.

```typescript
const client = new Anthropic({
  dangerouslyAllowBrowser: true
});
```

Certain organization and workspace settings, zero data retention (ZDR) among them, can still reject these browser requests with a 401 error.